**Q: scVI has finished training on my reference. How do I turn it into something that knows cell types, and keep it for next time?**

The scvi-tools skill's label transfer workflow, from the bio-research plugin in Anthropic's knowledge-work-plugins repository, initializes scANVI from the trained, unlabeled scVI model (`scvi_ref`) with `from_scvi_model`. It passes `labels_key="cell_type"`, the column that holds the reference annotations, along with `unlabeled_category="Unknown"`. The scANVI model then trains with `max_epochs=50`, compared with the 200 set for scVI, and is saved with `.save()` for later use.

```python
scanvi_ref = scvi.model.SCANVI.from_scvi_model(
    scvi_ref,
    labels_key="cell_type",
    unlabeled_category="Unknown"
)

scanvi_ref.train(max_epochs=50)

scanvi_ref.save("scanvi_reference_model/")
```